Postman released three Claude integrations beyond its Agent Mode assistant: a Claude Code plugin, a Claude connector, and a Claude skill. They bring Postman's API context into developers' agentic workflows. According to Anthropic's case study, developers working in Claude Code or Claude.ai can use them to test APIs by running collections, generate idiomatic client code, and keep Postman workspaces in sync with their codebase, all without leaving their preferred environment.